Once SQL has been written with Anthropic's Data Analyst plugin, there are two ways to run it. A user who prefers to execute it personally can copy and paste the query as delivered. Provided a data warehouse is connected, Claude is instructed to offer to run it and analyze what comes back. That offer is the sixth and last step of the plugin's `/write-query` skill.